A developer runs a code-review service in which each customer request says how tough the security check should be. He keeps near-identical copies of the reviewer's definition, one per level, and they keep drifting apart.

The Claude Agent SDK lets him build subagent definitions dynamically from runtime conditions. A subagent is a separate agent instance, described by an `AgentDefinition`. He writes a factory function that returns an `AgentDefinition` and calls it inside the `agents` option of `query()`. The agent is created at query time, so each request can use different settings.

```python
from claude_agent_sdk import ClaudeAgentOptions, AgentDefinition

def create_security_agent(security_level: str) -> AgentDefinition:
    is_strict = security_level == "strict"
    return AgentDefinition(
        description="Security code reviewer",
        prompt=f"You are a {'strict' if is_strict else 'balanced'} security reviewer...",
        tools=["Read", "Grep", "Glob"],
    )

options = ClaudeAgentOptions(
    allowed_tools=["Read", "Grep", "Glob", "Agent"],
    agents={"security-reviewer": create_security_agent("strict")},
)
```

The TypeScript equivalent is `agents: { "security-reviewer": createSecurityAgent("strict") }`.